**Token counting mirrors the Messages request**

Token counting on the Claude API accepts requests that use async tools and applies the same rules as a Messages request. Three items specific to async work are part of the count:

* the wait tool
* the text that the API adds to results
* any call that Claude still receives after a compaction summary

The second item is text the application didn't write itself.